`/v1/organizations/analytics/cost_report` is the wrong endpoint for per-user Claude Tag spend. It keeps only the top 100 combinations in each time bucket and gives no warning about the rest, so at larger organizations it can drop people from the report. Use `/v1/organizations/analytics/cost` instead, grouped by `claude_tag_user_id`. That endpoint is in beta and belongs to the Analytics API available on a Claude Enterprise plan.